`connect_to_server` is the method that opens the server connection in the Rust example client from the Model Context Protocol (MCP) client tutorial, version 2026-07-28. It belongs to the `MCPClient` struct. The method takes the command and arguments supplied on the command line and launches the MCP server as a child process. It also builds a `ClientConfig` from the rmcp crate that identifies the client as `mcp-client-rust`, version `1.0.0`.

```rust
let mut command = Command::new(&server_args[0]);
command.args(&server_args[1..]);

let process = TokioChildProcess::new(command)
    .with_context(|| format!("Failed to spawn server process for {:?}", server_args))?;

let config = ClientConfig::new(
    ClientCapabilities::default(),
    Implementation::new("mcp-client-rust", "1.0.0"),
);
```